A brewery chain's small IT team runs its label-copy generator on its own hardware and its tests in a CI pipeline. They assume that keyless sign-in to the Claude API requires a major cloud account.

Workload Identity Federation, which exchanges a signed JWT for a short-lived Anthropic access token, works with any standards-compliant OIDC issuer. Beyond the clouds, it covers:

- **GitHub Actions** CI workflows, using the Actions OIDC token
- **Kubernetes** clusters that are self-managed or on-premise, using projected service-account tokens
- **Okta** service applications, using the client-credentials flow
- **SPIFFE** JWT-SVIDs from SPIRE, Idira Secure Workload Access or another conformant issuer

To set it up, an organization admin opens `platform.claude.com/keys/workload-identity` in the Claude Console and selects **Connect workload**. GitHub Actions and Kubernetes have their own tiles. For other standards-compliant providers, such as SPIFFE or Okta, choose **Custom OIDC**.